Approval comes before any change: that is how the Claude marketplace listing describes the behavior of a set of Microsoft Advertising skills. Live work goes through a bundled PaidSync connector, whose address is mcp.paidsync.ai, and a user can instead supply Microsoft Advertising reports for the skills to work from. Both routes belong to the plugin called Microsoft Ads Skills by PaidSync.ai.